# Claude Cowork and the Five-Hour-a-Week Campaign

Claude Academy publishes a nonprofit marketing tutorial called "Plan a year-end campaign with Claude." The product at work in it is Claude Cowork, and the tutorial follows a single example campaign from its planning to its final report.

## The person in the example

The user is not a marketer. She is an operations lead, and her organization has no marketing staff. A year-end campaign still has to be planned, the job is hers, and the time available for it is five hours a week.

## The plan

That limit on her time shapes the plan. Working in Claude Cowork, Claude builds a campaign plan that fits her hours, so the campaign is sized to the five hours a week that she has.

## The span of the work

Planning is only the opening stage. In the tutorial, Claude Cowork helps at four points in the life of the campaign:

1. It plans the campaign.
2. It drafts the appeal, the message that asks supporters to give.
3. It flags issues before the appeal is sent.
4. It produces a board deck, a presentation for the organization's board, from the campaign's results.

The first three stages come before the appeal goes out, and the fourth comes after the campaign has ended. These stages describe what happens in the tutorial's example, where one operations lead uses Claude Cowork for all four.